**Slow tools and programmatic tool calling**

A database query that takes six minutes is too slow for a pending programmatic tool call on the Claude API. Claude's code, running in a code execution container, waits about 4 minutes for the client's result. Part of that period has already elapsed when the paused response arrives, since timing begins at the call itself. Scheduling work against the container's `expires_at` timestamp is unsafe, because it falls after the call times out. When the limit passes, the script receives a `TimeoutError`, raised within the code.